**Publishing skills to the library with no owner approval**

For skills and plugins to reach a Claude organization's library without waiting on an owner, installable by all members and with no alternative offering for the submitter to pick, the Publishing setting must be "Open". On Enterprise plans the listing can still be delayed: when Skill and plugin security scanning is on, others see a new item only after it passes, typically within a few minutes. Review also remains for Enterprise users on a custom role that lacks permission to publish organization-wide.